After a test call, Kwame, a QA tester at a telehealth software firm, has two files that his team's Linux bot saved from Zoom: `video.yuv` and `audio.pcm`. He wants to watch and hear them to confirm that the capture worked.

Raw YUV video and PCM audio files captured with the Zoom Meeting SDK on Linux have no headers, so the format has to be given explicitly. The Linux reference in the partner-built Zoom plugin (anthropics/knowledge-work-plugins) uses FFmpeg's `ffplay`:

```bash
# Play YUV video (adjust dimensions to match your output)
ffplay -video_size 640x360 -pixel_format yuv420p -f rawvideo video.yuv

# Play PCM audio
ffplay -f s16le -ar 32000 -ac 1 audio.pcm
```

Kwame changes `640x360` to the dimensions his bot actually wrote. The audio command matches the SDK's 16-bit little-endian PCM, with `32000` for the typical sample rate and `1` for mono.